Rafael operates the LLM gateway at a robotics company, the service that takes Claude Code's requests and forwards them to the model provider. He wants to route and schedule requests according to what kind they are, and he has been considering guessing that from the request contents.

Claude Code can label the requests for him. The environment variable `CLAUDE_CODE_GATEWAY_HINT_HEADERS` makes it send the gateway hint headers, which classify each request for routing and scheduling decisions at the gateway.

Two conditions apply. The variable requires Claude Code v2.1.273 or later, so Rafael should check which version the developers run. It also belongs in the rollout only when the gateway reads the hint headers. If his does, he adds it to the configuration that he distributes with `ANTHROPIC_BASE_URL` and the credential.